**Q: Removing a tool Claude no longer needs only makes the prompt shorter. Why did my cache hit vanish on that turn?**

Claude API prompt caching is a prefix match, and the prompt renders as `tools`, then `system`, then `messages`. Tool definitions occupy position 0, so removing one changes the opening bytes and invalidates the entire cache. Adding a tool or reordering the list has the same result.

Changing the model mid-conversation also forfeits the cache, for a different reason: caches are model-scoped, so an entry written for one model is not read by another. Choose the tool list and the model when the conversation begins and keep both fixed until it ends.